Every so often, Claude tells Rosa, a project accountant, to link her work Microsoft account again. Her IT team explains that the company deliberately makes people sign in at intervals and plans to keep that rule.

The prompts come from a sign-in frequency policy in Microsoft Entra Conditional Access, which applies to the background requests made by Claude's Microsoft 365 connector. With such a policy left in place, reconnect requests usually arrive much more often than the normal 90-day expiry.

When Rosa is asked to reconnect, she has two options before starting: she can sign out of Microsoft in her browser, or she can use a private browsing window. She then reconnects Microsoft 365 in Claude under Customize > Connectors and signs in with her work account.